**`event.index` as the key for tool input buffers (Python SDK)**

`event.index` identifies which content block a Claude stream event belongs to, so Python code can use it to key a dictionary of accumulated tool input. The parse is wrapped in `try`/`except json.JSONDecodeError` because the string is not guaranteed to be valid JSON.

```python
import json
import anthropic

client = anthropic.Anthropic()
tool_inputs: dict[int, str] = {}

with client.messages.stream(
    model="claude-opus-5-6",
    max_tokens=1024,
    tools=[
        {
            "name": "get_weather",
            "description": "Get current weather for a city",
            "eager_input_streaming": True,
            "input_schema": {
                "type": "object",
                "properties": {"city": {"type": "string"}},
                "required": ["city"],
            },
        }
    ],
    messages=[{"role": "user", "content": "Weather in Lisbon?"}],
) as stream:
    for event in stream:
        if event.type == "content_block_start" and event.content_block.type == "tool_use":
            tool_inputs[event.index] = ""
        elif event.type == "content_block_delta" and event.delta.type == "input_json_delta":
            tool_inputs[event.index] += event.delta.partial_json
        elif event.type == "content_block_stop" and event.index in tool_inputs:
            raw_input = tool_inputs[event.index]
            try:
                print(json.loads(raw_input))
            except json.JSONDecodeError:
                print(f"Invalid tool input: {raw_input}")
```